A consultancy ships one shared Claude client library to several customers. After a release that added a brief "working on it" caption during long waits, every request from one customer, a dental billing company, began failing with a 400 error. Other customers saw no trouble.

The caption is built on thinking titles, a beta option on Claude Platform that shows a short status line while Claude reasons before its answer. The library enables them by sending the beta header `thinking-display-titles-2026-12-01`. The billing company's organization is HIPAA-enabled, and thinking titles aren't HIPAA eligible, so any request from such an organization that includes this header returns a 400.

The fix is to omit the header for that customer. Thinking itself can stay, because thinking on `/v1/messages` is HIPAA eligible; only the titles are excluded.